**Where's the submission page for the Claude Connectors Directory?**

*I've looked around claude.ai/customize/connectors and can't see anywhere to send in my MCP server.*

That page is for browsing the directory for your own account. Submissions to the Claude Connectors Directory, the catalog of MCP servers that work across Claude products, go through the developer portal at claude.ai/directory/manage. Before you submit there, review the submission guidelines and make sure your server meets the security and compatibility standards, since submitted servers are reviewed for inclusion. You need a paid Claude plan to submit, and on Team and Enterprise plans an Owner makes the submission.